**Will I get notified, or do I have to keep checking the console?**

*We're enabling risk detection on self-hosted Claude Managed Agents, and honestly nobody here will remember to log in every morning.*

Set up email and the alerts come to you. Risk detection, the daily check in which Claude reviews agent sessions, emails you when a daily check finds new high-risk sessions or pauses an agent. For that to work, you connect a mail server to your self-hosted Claude Managed Agents server. This is a one-time configuration, and it's a recommended best practice. An alert might say, for example, that Marketing Bot has a new high-risk session flagged for using a credential it wasn't given.